Sandboxing an interactive app, setting its permissions, and reviewing the actions that its UI initiates are concerns shared by two Model Context Protocol (MCP) community groups. The Security IG is the related group on those three topics. The full scope, which also includes the threat model, security policy, and auditability of actions started from the UI, makes up the Security Model area of the MCP Apps Working Group.